`cma-dispatcher`, the Kubernetes dispatcher for Claude Managed Agents, has three flags that default to `cma-sandbox`. `-sandbox-template` names the SandboxTemplate the direct path (`-claim-mode direct`) builds Sandboxes from, `-warm-pool` names the SandboxWarmPool that claims check out from, and `-sandbox-service-account` names the ServiceAccount of the sandbox pods, where the value `default` is refused. `-token-audience`, the audience of the pods' projected tokens, defaults to `cma-dispatcher`. `-namespace`, the namespace of the sandboxes, defaults to the one in the service-account mount.